Real engagement data, call transcripts and deal activity are the three things that ground Claude's answers when it works with live Salesloft data, according to a listing on the Claude marketplace. Questions can cover pipeline status, conversations, contacts, accounts or deals. The listing that makes this claim is the one for Salesloft.